All of Ravi's notifications land on one URL, whether a call was scheduled, someone joined or a recording became ready. He maintains a scheduling tool for a consultancy and wants each kind sent to its own function.

The webhook server example in the Zoom plugin, part of Anthropic's knowledge-work-plugins repository, does this in a router called `handleEvent`. It uses a switch statement on five Zoom event names: `meeting.created`, `meeting.started`, `meeting.ended`, `meeting.participant_joined` and `recording.completed`. Any other event is logged as unhandled.

```javascript
function handleEvent(event, payload) {
  switch (event) {
    case 'meeting.created':
      handleMeetingCreated(payload);
      break;
    case 'meeting.started':
      handleMeetingStarted(payload);
      break;
    case 'meeting.ended':
      handleMeetingEnded(payload);
      break;
    case 'meeting.participant_joined':
      handleParticipantJoined(payload);
      break;
    case 'recording.completed':
      handleRecordingCompleted(payload);
      break;
    default:
      console.log(`Unhandled event: ${event}`);
  }
}
```

Each case passes the payload to a dedicated handler, where Ravi adds his own logic. The default branch lets him see in the logs which event names arrived without a matching case.